A research coordinator runs group interviews over Zoom and wants the words written down while people are still talking. She asks her team's developer what the moving parts would be.

The developer can follow the transcription bot scenario in the Meeting SDK Linux guide of the Zoom plugin, a partner-built plugin in Anthropic's knowledge-work-plugins repository. The bot's goal is to join meetings and transcribe conversations in real time. Once the meeting starts, the bot authenticates and joins through Zoom's Meeting SDK. It then starts raw recording, the step that enables access to raw data. Audio arrives as a PCM 32kHz stream through the callback `onMixedAudioRawDataReceived`. The bot passes that audio on to a transcription service, and the resulting transcript is stored.